**Budgets and outcomes alongside workflow runs**

Budgets and outcomes each change timing around dynamic workflow runs in Claude Managed Agents (beta). The budget can delay the agent: a run that ends while the session is paused at its budget gets the agent's turn only after the budget is raised or removed. A defined outcome delays evaluation: none starts while a run is running. The two meet at the agent's turn on the ending notice, which the server sends when a run ends, since that turn can start an evaluation.